The Alpha Vantage MCP Server is, according to its Claude marketplace listing, built for four kinds of work: portfolio analysis, valuation modeling, quantitative research and agentic workflows. The listing places its range of use "from quick ticker lookups to multi-step financial analysis."